Marcus runs training webinars for a software reseller. He wants to adjust how a saved session is configured and see figures on it, but his developer is confused by two function names that differ by a single letter.

The names come from the Zoom Meetings API, as inventoried in the partner-built Zoom plugin in Anthropic's anthropics/knowledge-work-plugins repository. Recording settings live at `/meetings/{meetingId}/recordings/settings`. GET reads them under the operation ID `recordingSettingUpdate`, despite the word "Update." PATCH changes them under `recordingSettingsUpdate`, with an extra "s." The HTTP method shows which one reads and which one writes.

For the figures, two calls return analytics for a meeting or webinar recording:

```
GET /meetings/{meetingId}/recordings/analytics_details
GET /meetings/{meetingId}/recordings/analytics_summary
```

Their operation IDs are `analytics_details` and `analytics_summary`. All four operations belong to the Cloud Recording tag.